A freelance developer, Diego, has a server that gets a notification when a Zoom meeting's live media stream starts, and he wonders which values to pull from it so his recording bot can connect.

According to the Zoom plugin's guide "Retrieve Meeting Details and Subscribe to Events", the `meeting.rtms_started` webhook contains `rtmsSessionID` and `meetingUUID`. RTMS is the bot-based channel for real-time media and events. The guide's sample handler at `POST /webhooks/zoom` reads both values from `payload.object`, passes them to `connectToRTMS`, the sample's function that opens the RTMS WebSocket, and replies with HTTP 200:

```javascript
app.post('/webhooks/zoom', (req, res) => {
  const { event, payload } = req.body;

  if (event === 'meeting.rtms_started') {
    const { rtmsSessionID, meetingUUID } = payload.object;
    connectToRTMS(rtmsSessionID, meetingUUID);
  }

  res.status(200).send();
});
```

The 200 reply sits outside the `if` block, so it is sent whichever event arrives.